**Comparison: the classification guide and its neighbors in the Claude Cookbooks**

The `capabilities/` directory of Anthropic's claude-cookbooks repository on GitHub collects guides that each explore one capability of Claude. Its README says that every guide discusses potential use cases, prompt engineering techniques and approaches for evaluating Claude's performance. Three of the guides involve retrieval-augmented generation (RAG), the practice of supplying Claude with retrieved, domain-specific knowledge, but they have different aims.

| Guide | Notebook, relative to `capabilities/` | Aim |
|---|---|---|
| Classification with Claude | `classification/guide.ipynb` | Using Claude for classification tasks, especially where business rules are complex and training data is limited |
| Retrieval Augmented Generation with Claude | `retrieval_augmented_generation/guide.ipynb` | Building a RAG system from scratch, optimizing it and creating an evaluation suite |
| Retrieval Augmented Generation with Contextual Embeddings | `contextual-embeddings/guide.ipynb` | Applying a new technique to improve a RAG system's performance |

In "Classification with Claude", RAG appears as part of the prompt engineering step, alongside data preparation, testing and evaluation. The subject of the guide remains classification, so it is the one to choose when the job is to assign categories under intricate rules with few training examples available.

That guide's folder, `capabilities/classification/`, holds more than its notebook. Beside `guide.ipynb`, which serves as the main tutorial, there is a `data/` directory with files for examples and testing, and an `evaluation/` directory with the evaluation scripts. Promptfoo is the tool that those scripts use, and `evaluation/README.md` gives the instructions for evaluation.